**How to give Claude the current branch from a Claude Code mod**

A mod's `prompt.submit` hook is a JavaScript handler for the prompts a user submits, with the prompt in `e.text`. These steps add the branch name whenever a prompt mentions a pull request.

1. Test `e.text` for `PR` or `pull request`, and pass other prompts on with `next(e)`.
2. Run `git branch --show-current` through `$.process.run`.
3. Check `exitCode`. The command fails outside a git repository, so the prompt should go through unchanged there.
4. Append a line to `context`, spreading the existing entries first so that anything an earlier hook added survives.

```javascript
on('prompt.submit', async ($, e, next) => {
  if (!/\bPR\b|pull request/i.test(e.text)) return next(e)
  const git = await $.process.run(['git', 'branch', '--show-current'])
  if (git.exitCode !== 0) return next(e)
  return next({ ...e, context: [...(e.context ?? []), 'Current branch: ' + git.stdout.trim()] })
})
```

Send `open a PR for this change` to try it. Your message appears in the transcript as you typed it, and Claude additionally reads a line such as `Current branch: feature/auth`. Text placed in `context` is for Claude only.

The same event supports two other outcomes. To replace a prompt typed as plain text, return `next({ ...e, text: newText })`. Unlike added context, the replacement shows up in the transcript and in your prompt history. To keep the prompt from being sent, return `{ drop: 'the reason' }` without calling `next`. The user then gets the text back in the prompt input and sees `Prompt dropped by a hook:` followed by the reason.